The dev container CLI, hosted at github.com/devcontainers/cli, is the tool for building and testing the Claude Code feature in the GitHub repository anthropics/devcontainer-features. That feature is a Dev Container Feature that installs the Claude Code CLI. Its test command passes the name `claude-code` after `-f` and ends with a dot:

```bash
# Test the feature
devcontainer features test -f claude-code .
```